`client.beta.sessions.create` is the Python SDK method that creates a session, an agent instance within an environment, in Claude Managed Agents (beta). It requires the ID of an agent and the ID of an environment. Below, `agent` and `environment` are resources created earlier:

```python
session = client.beta.sessions.create(
    agent=agent.id,
    environment_id=environment.id,
)
```

Agents are versioned resources. Because `agent` receives a plain ID string here, the new session uses the agent's latest version.